Handling risk in an investment or valuation model, under the best practices of the Financial Modeling Suite for Claude, involves identifying the key risks and quantifying them. Scenarios are weighted by probability, extreme cases are stress tested, correlation effects are taken into account, and confidence intervals are provided. These five practices make up the "Risk Management" list in the `creating-financial-models` skill of Anthropic's claude-cookbooks repository.